**What does Netflix use memory in Claude Managed Agents for?**

According to Anthropic, Netflix's agents use the built-in memory of Claude Managed Agents to carry context across sessions. Anthropic singles out two kinds of context that get carried forward: insights that took multiple turns to uncover, and corrections that a human made mid-conversation. The alternative this replaces is manually updating prompts and skills. Anthropic gave Netflix as one of its examples of teams building with memory when it announced the feature in public beta on the Claude Platform, alongside Rakuten, Wisedocs and Ando.